**Conversation state in the Claude Messages API**

By default the Claude Messages API is stateless: it does not carry a conversation from one call to the next, so every request includes the full history in `messages`. A conversation grows by two entries per turn. The first is an `assistant` message holding the previous response's `content` array, with nothing altered. The second is the new `user` message. During tool use, that array contains `thinking` and `tool_use` blocks, and they have to return to the API exactly as they arrived.

Developers may also author `assistant` messages themselves, and position determines what such a message does. In the following list, the hand-written reply is not a prefill, because a `user` message comes after it:

```json
[
  {"role": "user", "content": "Hello, Claude"},
  {"role": "assistant", "content": "Hello!"},
  {"role": "user", "content": "Can you describe LLMs to me?"}
]
```

An `assistant` message in the final position is a prefill, which is text that fixes how the response begins, such as in a set format or with no preamble. Only Claude 4.5 and earlier models that are not retired on the platform in use accept one.

What has been sent should stay fixed. After a request goes out, its `system`, `tools` and messages remain unchanged for the rest of the conversation. If they change, returning `thinking` blocks to a model with preserved thinking can produce a 400 error.

Message threads, a beta feature, alter the default. With a thread, the API can hold the conversation, and later requests carry only the new messages. Threads are best-effort and short-lived. An application should expect one to expire 5 minutes after the last response that the API stored, and every thread is deleted no more than 1 hour after its last use.